**Is it safe to write a test asserting that `anthropic-ratelimit-input-tokens-remaining` drops by exactly my prompt's token count?** *Claude API integration tests. The assertion keeps failing.*

Drop that assertion. The Claude API rounds its remaining-token figures to the nearest thousand, so the header can't be matched token for token against a prompt. The rounding covers three headers: `anthropic-ratelimit-input-tokens-remaining`, `anthropic-ratelimit-output-tokens-remaining` and `anthropic-ratelimit-tokens-remaining`. Read each as an approximate count of the tokens left before you are rate limited.

`anthropic-ratelimit-requests-remaining` counts something else: how many requests remain before rate limiting starts. Even apart from rounding, capacity is replenished continuously under the API's token bucket algorithm, which is another reason an equality check on remaining values is a poor test.